**Citing only some of my search results**

*The citation switch lives on each block, so I figured I could turn it on for our official docs and leave it off for some background notes in the same Claude API request. Is that OK?*

No. Although the `citations` field is written on each `search_result` block, the choice is all-or-nothing for the request. Every search result must have citations enabled, or every one must have them disabled. A request in which some are on and others are off results in an error. Keep the default in mind when you check your code: citations are disabled unless you set `"citations": {"enabled": true}`, so a block that leaves the field out counts as disabled and conflicts with blocks that enable it.